# Annotated configuration: process-level options in the TypeScript Agent SDK

Some fields of the `Options` object for `query()` concern where and how Claude Code runs rather than what the prompt says.

```typescript
import { query } from "@anthropic-ai/claude-agent-sdk";

const controller = new AbortController();

for await (const message of query({
  prompt: "List the packages in this workspace",
  options: {
    executable: "node",
    cwd: "/work/app",
    additionalDirectories: ["/work/tools"],
    debugFile: "/tmp/agent-debug.log",
    abortController: controller,
  },
})) {
  console.log(message);
}
```

* **`executable`** selects the JavaScript runtime: `'bun'`, `'deno'` or `'node'`. Left out, it is auto-detected. Arguments for that executable go in `executableArgs`, which defaults to `[]`.
* **`cwd`** is the current working directory and falls back to `process.cwd()`.
* **`additionalDirectories`** (`string[]`, default `[]`) opens further directories to Claude. Every entry reaches Claude Code as `--add-dir`, which means that under the `project` setting source the directory's skills, commands and subagents are loaded too.
* **`debugFile`** sends debug logs to the given path and implicitly enables debug mode, so `debug: true` isn't needed alongside it. On its own, `debug: true` enables debug mode for the Claude Code process.
* **`abortController`** accepts an `AbortController` for cancelling operations. Keeping a reference to it, as above, lets other code trigger the cancellation.

Two options not shown extend a session in other ways. `betas` (default `[]`) enables beta features, and `hooks` (default `{}`) registers hook callbacks for events.